**We want to retire a Claude Managed Agents environment, but a few sessions are still running on it. I assumed that retiring it would kill them. Is there a gentler way in Java?**

Archive it. In the Anthropic Java SDK, archiving turns a Managed Agents environment read-only, and the sessions that already use it keep going. Your running work is not cut off by the call.

```java
client.beta().environments().archive(environment.id());
```

The method sits in the beta namespace and takes the environment's ID (the `env_...` value). Archiving is a separate operation from deletion: `client.beta().environments().delete(environment.id())` is allowed only when no session references the environment. Since you still have sessions pointing at yours, deletion isn't available, and archiving is the operation that suits your situation.